A finance team lead named Tomás gets notes on earnings releases from three colleagues, and each one organizes them differently. He wants a model to produce a report per quarter that he can scan heading by heading.

A good model for this is the Claude Cookbook recipe "Using Haiku as a sub-agent" (published March 13, 2024), a Python example on the Claude API. It uses Claude Haiku 5.5 (`claude-haiku-5-5`) as a sub-agent, a model call assigned to extract information from an earnings PDF. In the sample output, an extraction from a quarterly Apple PDF is a Markdown report with numbered sections, including:

1. Document Identification
2. Total Net Sales for the Quarter
3. Net Sales by Category
4. Net Sales by Reportable Segment
5. Key Contributors to Changes in Net Sales

Tomás can aim for that outline in his own quarterly extractions.